"Lossless stream reconnect" names a three-step recovery for Rust clients of Claude Managed Agents (beta) whose server-sent events (SSE) stream drops mid-turn. Step one opens the stream again. Step two reads the session's history with `events.list(&session.id).auto_pager()`. Step three skips every event whose ID the client has already handled. The first step uses the same calls as the original connection:

```rust
let events = client.beta().sessions().events();
let mut stream = events.stream(&session.id).await?;
```